A developer at an architecture firm has put a documentation MCP server behind the firm's Claude Enterprise MCP tunnel. The Owner asks which address to type into claude.ai, and the developer nearly sends the internal one, `http://docs-mcp.example.corp:8080`.

Each MCP server needs one custom connector, and the connector URL is built from three parts:

- The route name, which is the name mapped to the server in the tunnel stack, here `docs`.
- The tunnel domain from the tunnel's page, such as `abc123.tunnel.anthropic.com`.
- The server's path, here `/mcp`.

Joined together, they give:

```
https://docs.abc123.tunnel.anthropic.com/mcp
```

The path appears here, while the route's internal URL has none. When the firm later adds a second MCP server, that server gets its own connector, whose URL starts with its own route name.